**Q: New to Claude Code. It worked yesterday and today it says my OAuth token was revoked. Did I break something?**

Your saved login is no longer valid, and you need to sign in again. The OAuth token is the credential behind that login, and Claude Code reports the problem in one of these forms:

```text
OAuth token revoked · Please run /login
Please run /login · API Error: 401 OAuth access token has expired ...
```

Type `/login` at the Claude Code prompt to sign in again. One case needs a different fix: the same messages appear when a long-lived token in the `CLAUDE_CODE_OAUTH_TOKEN` environment variable expires or is revoked. There, generate a fresh token with `claude setup-token` and restart with it, or unset the variable before running `/login`.